An admin who needs to stop scheduled tasks in Cowork and Code for Claude for Government members can do so with one switch, which takes effect where Claude Desktop is version 2.110.0 or newer. The switch arrived in release 2026.10.14.1 and starts out turned on. It is listed under Config > Product availability with the name **Scheduled tasks**.